**`pdf-processing`: what is inline and what is linked**

`pdf-processing` is Anthropic's example Agent Skill for the high-level guide pattern, in which `SKILL.md` gives an overview and links to detailed files. Its "Quick start" heading holds a short Python snippet that extracts text with pdfplumber. Its "Advanced features" heading links to `FORMS.md` for the complete form filling guide, `REFERENCE.md` for all API methods and `EXAMPLES.md` for common patterns. Claude loads each of the three only when it is needed.

```python
import pdfplumber
with pdfplumber.open("file.pdf") as pdf:
    text = pdf.pages[0].extract_text()
```